Connecting Claude Desktop on third-party (3P) to a managed MCP server can involve more hosts than the server's own URL. Google's Gmail server needs `gmail.googleapis.com`, and where they are configured, the `oauth.authorizationServer` host and `login.microsoftonline.com` have to be reachable too. To build the perimeter firewall rules for this optional feature, an administrator collects the server URL and these additional hosts from every entry in `managedMcpServers`.